**Keeping the details that a summary would drop**

Yuki's agent reviews supplier catalogs with the Anthropic Python SDK's `tool_runner`. After its history is summarized, part numbers from earlier catalogs go missing.

Context compaction replaces history with a summary, so some detail is always lost. The Claude Cookbook (November 2025) recommended three mitigations: write a custom summary prompt that preserves critical information, set a higher threshold for tasks needing extensive historical context, and make tasks modular so each phase builds on summaries rather than raw details. The first two are settings:

```python
compaction_control={
    "enabled": True,
    "context_token_threshold": 120000,
    "summary_prompt": """Preserve each supplier name and part number,
progress so far, and next steps. Wrap in <summary></summary> tags.""",
}
```

Her 120,000 falls in the high range of 100k-150k, which keeps more raw detail at higher per-call cost. For the third, Yuki finishes and records each catalog before starting the next. The parameter requires SDK 0.74.1 or later.